**Q: When Anthropic's lesson differentiation skill splits a social studies lesson into levels, does each group end up with a different lesson?**

No. The social studies reference in the `k12-lesson-differentiation` skill, one of the skills included with Claude for Teachers, has a rule called R6, "Invisible modifications." It tells Claude to keep three things constant across the below, at and above grade-level tiers wherever that is pedagogically possible: the essential question, the source context and the core task. The rule sums up the rest in four words: "Only the supports differ." A class split into three groups therefore investigates one question and does one core task, while the help printed on each worksheet changes from tier to tier.